`name`, `input` and `id` are the three fields a caller reads from a `tool_use` block in a Claude Messages API response. The block's presence is the signal to send a result back. `name` says which tool is meant, `input` contains the arguments, and `id` identifies this particular call.

```json
{"type": "tool_use", "id": "toolu_abc123", "name": "get_weather", "input": {"location": "Paris"}}
```

Here the tool is `get_weather`, the arguments are `{"location": "Paris"}` and the call is `toolu_abc123`.